**Q: I want to count how many new chats start inside projects versus outside them. Can the compliance activity feed tell me that?**

It can, through the `claude_chat_created` activity (object `ClaudeChatCreated`), which the Compliance API records when a user creates a chat. Each one carries `claude_chat_id`, the tagged ID of the new conversation, such as "claude_chat_01HX...". It also has an optional `claude_project_id`, such as "claude_proj_01HX...", which names the project the chat was created in, if any. Fetch the events and group them by whether that project field has a value:

```
GET /v1/compliance/activities?activity_types[]=claude_chat_created
```